A user who wants Claude to carry on with a task after the device goes to sleep, the connection to the host drops, or the app is shut can get that behavior when the Claude Code engine runs on a remote host. Claude Desktop provides this arrangement through SSH remote sessions. The work is not fully independent of the app, since a tool call that depends on Claude Desktop's answer can stall or fail during the gap.